**If three cloud platforms all mark browser use as "Available," can I treat them as interchangeable?**

Not for model choice. Amazon Bedrock (bedrock-runtime), Claude Platform on AWS, and Microsoft Foundry (hosted on Azure) each give the browser use tool the status Available through the Messages API, so Claude can work with webpages in your browser on any of them. The supported models differ, though. Bedrock-runtime lists 13 models, Claude Platform on AWS lists 11, and Azure-hosted Foundry lists seven. As an example, Claude Opus 5.6 appears on the first two only, and Claude Mythos 5.2 appears on bedrock-runtime alone among the three. Check the specific model against the specific platform before adding `browser_toolset_20260801` to a request.